# Profiles Versus CSV Bulk Fill in PDF Tools

PDF Tools, the Claude marketplace package for local PDF work in Claude Desktop, fills W-9s, 1099s, rental applications, waivers and any other fillable PDF. It offers two ways to avoid retyping data.

| | Reusable profiles | Bulk fill |
|---|---|---|
| Data comes from | Saved personal or business details | CSV data |
| Suited to | Repeated forms that need the same details | Many PDFs filled together |
| Tools | `save_profile`, `load_profile`, `list_profiles`, `fill_with_profile` | `bulk_fill_from_csv` |

A profile suits someone who supplies the same business details on form after form. Bulk fill suits someone who already has the data in a CSV file and has many PDFs to complete.

## Checking the result

Required fields can be validated before submission, and the package includes `validate_pdf` among its tools. A visual check is possible in the interactive viewer, whose sidebar lists form fields with their fill status. The same viewer has navigation, zoom, search, text selection and fullscreen, and it allows pages to be reordered, rotated or removed before saving.

## The reverse direction

CSV also serves as an output format. With `extract_to_csv`, structured data moves out of PDFs and into a CSV file.

## Who these features serve

The listing for PDF Tools names operators processing forms and accountants handling tax documents among the people it suits best, alongside lawyers organizing contracts and researchers reviewing papers, all of whom need more than a viewer. It says that supported documents go beyond forms to contracts, research papers, technical manuals, invoices, financial statements, scanned documents, municipal packets and encrypted PDFs.